**Reading connector request blocks from TypeScript**

*Q: Connector request blocks: how to fetch one vs. all? Anthropic TypeScript SDK.*

A: Two beta methods on `client.beta.organization.connectorRequestBlocks` cover this. For a single block, call `retrieve` with the directory connector ID; for the collection, call `list`, which has no ID argument.

```ts
const block = await client.beta.organization.connectorRequestBlocks.retrieve(
  directoryConnectorID,
  { ...params },
);
const blocks = await client.beta.organization.connectorRequestBlocks.list({ ...params });
```

The first maps to GET /v1/organizations/connector_request_blocks/{directory_connector_id} and returns a `BetaConnectorRequestBlock`. The second maps to GET /v1/organizations/connector_request_blocks and returns a `BetaConnectorRequestBlocksPageCursor`.